A document conversion service lists backup models for cases where the primary model refuses. After long conversions started reporting their results later, requests began failing with a 400 error.

Server-side fallback works with async tools on the Claude Messages API, with limits. The limits apply to a request that has the wait tool, a running result (`status: "running"`), or a late result, which is a later `tool_result` for the same call. Every model listed in `fallbacks` must support async tools, and a single unsupported entry causes the 400 error.

Remove unsupported models from the list, or send `fallbacks: "default"`. With that value, the API skips fallback models lacking support. If no fallback model remains for the refusal's category, the refusal stands. Moving the retry into the service's own code doesn't lift the requirement, because a client-side fallback model must support async tools too.